Half the story is missing from the reports of a website-monitoring bot for a news publisher. An ad script throws errors the instant an article opens, and editors see them in their own browsers. Yet when Claude asks for the page's console messages and network requests, the early entries are absent.

The cause is in the publisher's own setup. With the browser use tool (`browser_toolset_20260801`), the application executes every call, and nothing runs on Anthropic's side. The members `read_console` and `read_network` therefore depend on the browser automation behind them. They return only what that automation is able to capture, and only starting from the moment it attached to a tab. Errors logged before attachment never reach Claude. The team should attach its automation to the tab before the article loads, and check which console and network entries that automation actually records.